Where and when you launch a long MCP Task (an extended MCP call that needs async tools) decides whether its script can receive the result in Claude Managed Agents (beta). On first-party Claude Managed Agents, use a new session, since the risk can appear in sessions several days old. On Claude Platform on AWS, use the primary thread and send a `user.message` within 6 hours of the last user event; the message doesn't cover a subagent's thread. The risk is required reauthentication, which leaves the session idle with an error and the script without its result.